**`--repository-folder`**

`--repository-folder <owner>/<repo>=<folder>` maps a repository to a folder on a Claude Code self-hosted runner, the process that executes cloud sessions on your hosts in the public beta for Team and Enterprise plans. At `--capacity 1`, the runner uses `<folder>` as the clone of that repository, provided no `checkout` hook prepares it, which lets you reuse a pre-warmed checkout. The flag is unset by default, repeatable, and needs Claude Code v2.1.328 or later. Its variable, `SELF_HOSTED_RUNNER_REPOSITORY_FOLDER`, takes comma-separated entries.

```
--capacity 1 --repository-folder acme/web=<folder>
```